**Q: Was the Code with Claude session on Microsoft Foundry in San Francisco just a talk, or did people actually build something?**

It was a hands-on workshop. The session, titled "Build AI agents using Claude in Microsoft Foundry," had participants work through three steps themselves. They provisioned Claude in Microsoft Foundry, used Claude Code to connect it to a real MCP (Model Context Protocol) server, and then built a working agent. The session description promised that attendees would leave with running code, and it added a cupcake as proof: "You'll leave with running code and a cupcake to prove it."